Confirming that a Claude Code hook script emits valid JSON takes two shell lines: `output=$(./your-hook.sh < test-input.json)` captures the result, and `echo "$output" | jq .` checks it. To exercise a command hook (a bash-based hook) directly, feed it sample input with `echo '{"tool_name": "Write", "tool_input": {"file_path": "/test"}}' | bash ${CLAUDE_PLUGIN_ROOT}/scripts/validate.sh` and then read `$?` for the exit code. Both techniques appear among the debugging steps in the plugin-dev hook-development skill.